In the `programs` field of a Claude Platform user profile, `null` says that Anthropic has no status to report for that program. It can sit under a single key, or under all of them. Every key is `null` when Anthropic hasn't enabled programs for the platform's organization, so a retrieved end customer profile then looks like this excerpt, where `efs` is Enterprise Frontier Safeguards:

```json
{ "programs": { "cyber": null, "efs": null } }
```